`anthropic_rbac_group_member` is a resource in the Anthropic Terraform provider, which is installed from the source address `anthropics/anthropic` and is in public beta. The resource manages one User's membership in an RBAC Group. It has two required arguments, both of type String: `rbac_group_id` holds the ID of the RBAC Group, and `user_id` holds the ID of the User.

```terraform
resource "anthropic_rbac_group_member" "example_rbac_group_member" {
  rbac_group_id = anthropic_rbac_group.example_rbac_group.id
  user_id       = "user_01WxYzAbCdEfGhJkMnPqRsTu"
}
```